**Finding out whether and why Claude stopped following a pull request**

When Claude seems to have quit working on your pull request in Claude Code, first confirm whether the watch, the ongoing work started by `/ship` or `/steward`, is still active. Wait until Claude is idle in a terminal session and type `/tasks`. To learn why a watch ended, find the line that has the explanation after "because"; it starts with `Stopped watching`. Not every such line includes a restart command, but when one appears there, typing it is how you start the watch again.